Data sharing and zero data retention are the two project settings that open Claude Opus 5.6 on Claude Models on Google Cloud (Google managed). Either one is enough: the Google Cloud project has data sharing turned on, or zero data retention has been approved for Claude Opus 5.6. A project with neither gets a 403 error back from its requests to that model.